A game studio keeps everything in one large repository, and the audio team stores its own Claude Code skills in a `.claude/skills` folder inside its subdirectory. Rafael starts Claude Code at the repository root with the Bash sandbox on, and the audio skills never load.

The cause is a change to nested skill loading in Claude Code 2.1.319. With the Bash sandbox on, skills in `.claude/skills` folders below the starting folder load only if the user starts Claude Code there or moves there with `/cd`.

Rafael has two options. He can start from the audio team's folder:

```bash
cd audio
claude
```

Or he can stay in the running session and use `/cd` to move into that folder. The restriction is stated for sessions with the Bash sandbox on.